# Questions to ask of each response in an async tools loop

After every `client.messages.create` call, a Python loop for async tools on the Claude Messages API sorts the response. Async tools are slow calls answered first with `"status": "running"`. `wait` is the declared tool (`wait_20261101`) that Claude calls when it needs a result, and a hold is the time you leave it unanswered.

**Is `stop_reason` `tool_use` or `end_turn`?** If neither, quit and keep the response out of `messages`. With `max_tokens`, for example, a tool call may be incomplete.

**Are there no tool calls?** Claude has ended its turn, but running work continues. Store the response unless it is empty, then wait up to an idle limit longer than your slowest tool (Anthropic's example uses 1800 seconds). Send whatever finishes in a new request, or exit if nothing does.

**Is every call a `wait`?** Only then hold:

```python
limit = 0
if all(call.name == "wait" for call in calls):
    timeouts = [call.input.get("timeout_seconds") for call in calls]
    limit = min([MAX_WAIT_SECONDS, *(t for t in timeouts if isinstance(t, int))])
```

`MAX_WAIT_SECONDS` is the value you declared as `max_wait_seconds`. The hold ends early when a running call finishes. For a response that mixes `wait` with other tools, the limit stays 0, which just picks up finished calls.

**What does `wait` get back?** A plain `tool_result`. Anthropic's loop says "A result arrived." when late results came in, "No news. The wait ended after N seconds." when calls are still going, and otherwise "No call is running."

**When is the response stored?** After the hold, together with its results, so that an error while waiting can't strand a call without an answer. In the `user` message, results for this response's calls, `wait` among them, come before the late final results.